To take a Claude Developer API key out of service while keeping a way back, choose **Disable** on the API keys page at `platform.claude.com/keys/api-keys` in the Claude Console. The way back is **Re-enable**, and it is blocked for as long as the **Allow creating new API keys** setting is off. When a key should stop for good, the page offers a permanent option, **Delete**.